**No error, no charge and no inherited reasoning**

A fallback response on Claude Platform doesn't build on the reasoning of the model that refused, because none of that model's permitted fallback models, the ones allowed to take over its refusals, is able to read it. Nothing fails as a result. Content of this kind that a model can't read is discarded by the API without an error and left off the bill. The discarded items are the declining model's thinking blocks.